# Sent or received? Point of view in inter-thread messages

Agents in a Claude Managed Agents multiagent session (beta) exchange messages between session threads, one thread per agent. Two event types record the traffic, and their names take the viewpoint of whichever stream carries them. `agent.thread_message_sent` says that the thread being read sent a message. `agent.thread_message_received` says that a message from another thread arrived at the thread being read.

Consider the primary thread, the session-level stream at `/v1/sessions/{session_id}/events/stream`. When its agent hands a subagent a task or a follow-up, the stream shows a *sent* event carrying `to_session_thread_id`, `to_agent_name` and `content`. When a subagent answers with a report or asks a question, the stream shows a *received* event carrying `from_session_thread_id`, `from_agent_name` and `content`. From the child's side the picture is reversed: the delegated task appears on the child's own stream as `agent.thread_message_received`.

Two senders deserve special attention.

An advisor consultation uses the ordinary thread events, identified by the reserved name `anthropic.advisor`. That value fills `from_agent_name` when the advice is delivered, and fills `agent_name` on the thread's lifecycle events.

A workflow is a program that the primary thread's agent writes and the server executes in a workflow run. Each thread of the run gets, as its first `agent.thread_message_received`, a prompt that the workflow wrote. On that event `from_session_thread_id` holds the primary thread's ID, while `from_agent_name` is left unset by the API. Code that labels messages by sender name has to allow for the missing value. The wording of this prompt is not guaranteed, so a client should not parse it.